**Briefing: Claude Arrives on Android (July 16, 2024)**

*What happened.* On July 16, 2024, Anthropic announced the Claude Android app. With that release, Claude was available on three platforms: the web, iOS and Android.

*Which model it offered.* Android users gained access to Claude 3.5 Sonnet at launch. Anthropic's announcement called Claude 3.5 Sonnet "our most powerful model." That description belongs to July 2024 and reflects Anthropic's lineup on the date of the announcement.

*What it cost.* According to the announcement, the app is free. It is accessible with all plans, and Anthropic named Pro and Team specifically among them.

*How it relates to the other Claude apps.* Anthropic stated that the Android app works just like Claude on iOS and the web. One feature it listed under that heading was multi-platform support, meaning that a user can pick up and continue a conversation with Claude across the web, iOS and Android apps. A conversation begun on the web, for instance, can be carried on from the Android app, and one started on Android can be resumed on iOS.

*Summary of the launch facts:*

- Announcement date: July 16, 2024
- Platforms covered after launch: web, iOS, Android
- Model highlighted: Claude 3.5 Sonnet
- Price of the app: free
- Plan access: all plans, including Pro and Team